A developer who needs to see which resources a Managed Agents session has, such as a file or a GitHub repository, can ask the Claude API for that list with a single GET request. The request goes to `/v1/sessions/{session_id}/resources`, with the session's ID filled into the path. This operation is named List Session Resources, and it is part of the beta API.